Who has the final word on whether something is significant or material? Auditors do, because "significance" and "materiality" depend on context, according to a notice in Anthropic's finance plugin. The same notice asks that every testing workpaper and assessment go to qualified financial professionals for review, and it rules out audit or legal advice. It appears at the top of the `audit-support` skill, which assists with SOX compliance workflows and aims to support professionals as they build and evaluate internal controls and audit documentation.